**Federated connections in Claude Tag need an agent session**

Federated connections in Claude Tag, gateways included, work only in agent sessions, such as a Slack channel. They don't work in personal sessions, such as a direct message with `@Claude`, which run under a person's own account. A request made from a personal session gets HTTP 403 with a reason that starts like this:

```text
request blocked: federated connections work only in agent sessions
```

Test again from a new thread in a Slack channel where the connection applies.